A lawyer has just become the only in-house privacy counsel at a software company. Contracts about data handling, requests from individuals about their data, product assessments and new rules all reach her desk, and she wants drafting help that follows her company's own positions.

The Privacy Counsel Plugin, `privacy-legal`, in Anthropic's GitHub repository anthropics/claude-for-legal covers these in-house workflows: DPA (data processing agreement) review, drafting responses to DSARs (data subject access requests), PIA (privacy impact assessment) generation, and gap analysis between a regulation and the company's policy. The plugin is built around a team practice profile, which it learns from three of the team's real documents: its privacy policy, its DPA template and a reference PIA. Every output is a draft for attorney review, so she reviews each one and decides.